**40, 8, 12 and 8: what each number measures**

Eight pixels shows up twice, as the padding above and below the content and as the corner radius. Twelve pixels is the padding at the left and right sides. Forty pixels is the height, written in CSS like this:

```css
min-height: calc(40em / 14);
```

The numbers hold for 14-pixel text, the default, on a page whose root font size is 16 pixels. Together they describe the box of the Claude button that apps show for sign-in or Linked billing through Claude Platform OAuth (beta).